A regulatory submission calls for a thorough account of how AI was involved, whereas an internal strategy document might carry only a brief one. Because the right level of detail depends on who is reading, the author asks the AI tool that is helping with the draft, such as Claude, to adjust it accordingly. This is the third step, adapting for the audience, in creating an AI diligence statement with AI assistance.